Scheduled deployments belong to Claude Managed Agents and are configured through deployment fields. They can also be managed as code: deployments are among the six resource types that `ant apply` creates and updates from files, next to agents, environments, skills, memory stores and vaults. The command requires CLI version 1.30.0 or later. Commit the `claude-lock.json` lockfile that `ant apply` writes, so that later runs update an existing deployment instead of creating another one.